Owen manages support for a small accounting software company and currently copies help articles into a Claude prompt by hand whenever a customer asks something product-specific. He asks a developer for the simplest automated version. That version is a basic retrieval augmented generation (RAG) pipeline, which lets Claude draw on a company's own knowledge base. Many in the industry call it "Naive RAG."

The Claude Cookbook RAG guide (published July 2, 2024) lays it out in three steps:

1. Chunk the documents by heading, so that each chunk contains only the content under one subheading.
2. Embed each document, turning its text into a vector.
3. Use cosine similarity to retrieve the documents that will answer the query.

The guide labels this bare bones approach Level 1 and builds it in Python with Voyage AI embeddings and an in-memory vector database.